**Terse one: post-compaction on `claude-sonnet-5-5`, two kept turns with thinking, need to restate a rule. Slot it between them?**

No. With Claude API compaction (beta, `compact-2026-09-04`) on a model with preserved thinking, a `role: "system"` message placed before or between the kept turns invalidates every kept thinking block that follows it. Kept turns are the ones that come after the compaction block, and they must stay contiguous and unchanged.

The restated rule goes last, directly after your new `user` message:

1. Compaction block
2. Kept turns, if any
3. New `user` message
4. `role: "system"` message

The same slot serves for restating an effort level or a tool change.